**I listed every HTTP method in my Claude Tag block entry. Is the host fully blocked?**

*I put in all seven values that `methods` accepts, so I assume the entry stops everything.*

It doesn't. In the Claude Tag API (beta, Claude Enterprise organizations only), the `methods` field of a domain entry takes `GET`, `HEAD`, `POST`, `PUT`, `PATCH`, `DELETE` and `OPTIONS`. A block entry blocks just the methods in its list, so a method outside those seven, such as `PROPFIND`, isn't blocked by your entry. Set `methods` to `null` to have the entry block every method:

```json
{
  "match": {"hosts": ["example.com"], "methods": null},
  "action": {"type": "block"}
}
```

Every method is also the default when you add a block entry and leave `methods` out.